**Q: We're building an on-call Slack channel around Claude Tag from scratch. Are there any templates or playbooks, so that I'm not inventing it all myself?**

Look at the On-call kit, at https://github.com/anthropics/oncall-kit. It provides reference playbooks, templates and guided setup for an on-call channel. The kit is a related resource for watching monitors and alerts with Claude Tag, where Claude checks dashboards on a schedule or investigates alerts as they arrive in Slack. For that monitoring work, the channel also needs a Monitoring connection such as Datadog, Sentry or PagerDuty. You can check for one by asking `@Claude what can you access from this channel?`.